**Q: I'm new to Zoom Contact Center. My app has to create, view, edit and remove individual user profiles, and also show a list of everyone. What permissions do I ask for?**

You need five OAuth scopes, as listed in the granular scopes reference of the Zoom plugin in Anthropic's knowledge-work-plugins repository. Four apply to a single user:

- Create a user's profile: `contact_center:write:user:admin`
- Get a user's profile: `contact_center:read:user:admin`
- Update a user's profile, or update a user's status: `contact_center:update:user:admin`
- Delete a user's profile: `contact_center:delete:user:admin`

The fifth is for your list of everyone. "List users' profiles" is mapped to a separate scope, `contact_center:read:list_users:admin`, rather than to the single-profile read scope.